**Q: A colleague told me the Employment Legal plugin for Claude is just one chat prompt for HR questions. Is that right, or does it come with separate pieces?**

Your colleague is mistaken, because the plugin has several named components. Employment Legal includes the skills cold-start-interview, customize, expansion-kickoff, expansion-update, handbook-updates and hiring-review, and it also includes an agent named leave-tracker. Two of the skills deal with setup: cold-start-interview does the initial setup, and customize changes one part of the profile afterward. The pair expansion-kickoff and expansion-update handles international expansion projects. Proposed handbook changes go through handbook-updates, while offer letters go through hiring-review. The leave-tracker agent runs weekly and monitors open employee leaves that have hard legal deadlines.